**Why a coding SDK got a broader name**

An agent harness built to run a coding tool turned out to be able to run many other kinds of agents as well. That was Anthropic's explanation on September 29, 2025, when it said it was dropping "Code" from the name of the SDK behind Claude Code and putting "Agent" in its place. The announcement came in the article "Building agents with the Claude Agent SDK," which said the Claude Code SDK was being renamed the Claude Agent SDK.